**Q: Does Claude Haiku 5.5 get more expensive to cache once a prompt gets really long?**

Yes. Claude Haiku 5.5 is priced by prompt length, and its prompt caching rates follow that split at 100,000 tokens.

For prompts up to 100,000 tokens, the prices per million tokens are $0.10 for base input, $0.125 for 5-minute cache writes, $0.20 for 1-hour cache writes, $0.01 for cache hits and $0.50 for output.

For prompts over 100,000 tokens, they become $0.50 for base input, $0.625 for 5-minute writes, $1 for 1-hour writes, $0.05 for cache hits and $2.50 for output.

Cache reads and cache writes count toward a request's prompt length on a model priced this way, so cached tokens are part of what determines the tier.